To locate a particular moment in a video, or to ask a question about its content, a user of the VideoDB plugin from the Claude marketplace can run this command:

```
/videodb:find <YouTube link, URL or m- id> <what to look for, or a question>
```

The first argument identifies the video and the second states the search or the question. The plugin's skill for the same purpose is `video-search`, whose listed scope is searching inside a video, a library or a meeting recording.